# Troubleshooting: can't start a Claude Code cloud session or run `/web-setup`

**Symptom:** You can't start a cloud session (a Claude Code session that runs on cloud infrastructure), or `/web-setup` is unavailable. `/web-setup` is the terminal command that sends your local `gh` CLI token to your Claude account so that sessions can reach whatever repositories the token can access, even without the Claude GitHub App.

Work through these causes in order.

1. **Plan or seat.** Cloud sessions come with Pro, Max, Ultra, and Team plans. On Enterprise, your seat must include Claude Code.
2. **Custom roles.** When custom roles govern your access, one of your roles needs the cloud sessions permission before you can start sessions on Anthropic's infrastructure from the browser, apps, or terminal. Ask an Owner to add it at **Organization settings > Roles**.
3. **Zero Data Retention.** If your organization has it enabled, both `/web-setup` and the other cloud session features are unavailable.
4. **Customer-managed encryption keys (CMEK).** Organizations that use CMEK can't start cloud sessions.
5. **HIPAA configuration.** With it applied, `/web-setup` can't be used. Cloud sessions themselves can still become available, because an Owner can turn them on once the unified HIPAA configuration is applied. Ask an Owner two things: whether the unified configuration is applied, and whether cloud sessions are on.
6. **Quick setup.** On Team and Enterprise plans this organization setting is off by default, and `/web-setup` stays hidden while it is off. An Owner turns it on at **Organization settings > Claude Code**.

The other way to connect GitHub is to authorize the Claude GitHub App during web onboarding.